For best results when one prompt is fed to Claude repeatedly, that prompt should contain two things: explicit completion criteria, which state when the task counts as finished, and success metrics, which state how the outcome is measured. This recommendation comes from the Claude plugin marketplace listing for Ralph Loop, the plugin implementing the Ralph Wiggum technique, and it applies to the prompt given with the `/ralph-loop` command.